The `explore` format of the Anthropic CLI (`ant`) is an interactive TUI (terminal user interface), and it can open without being requested. List and retrieve commands launch it when they run at a terminal with no `--format` flag; `stream` did the same before `ant` 2.17.0. On lists and streams, `explore` ignores three flags: `--transform`, `-r` and `--max-items`. For a list, passing `--format json` avoids the TUI:

```sh
ant beta:agents list --max-items 5 --format json
```